**I tick off a phase as "completed" whenever the phase ended event comes through for a Managed Agents workflow run. Safe?**

No, that can mislabel phases. In Claude Managed Agents (beta), a workflow run is background work started by the session's agent, and `workflow_run.phase_started` marks the run's plan entering a phase. The phase ended event, `BetaManagedAgentsWorkflowRunPhaseEndedEvent`, means that the plan left the phase or that the run's end closed it. It does not say whether the plan finished the phase's work, or why it left.

What you can depend on is pairing and order. One phase ended event is emitted for every `workflow_run.phase_started` event, and it comes before the run's `workflow_run.status_ended`. Label such a phase "ended" instead of "completed".